**Checking my understanding: to view someone's screen share in the Zoom Video SDK for Windows, I need an object that the SDK hands me in a callback?**

That's right. Share subscription uses an `IZoomVideoSDKShareAction`, and the Zoom plugin's singleton hierarchy guide warns that this object must come from the callback, which is `onUserShareStatusChanged` on your `IZoomVideoSDKDelegate`. Once you have it, there are two options. Its share canvas lets the SDK render the share into your window, and its share pipe delivers raw share data to a delegate of yours.

```cpp
// SDK-rendered share
shareAction->getShareCanvas()->subscribeWithView(hwnd, aspect);

// Raw share data
shareAction->getSharePipe()->subscribe(res, delegate);
```